# Placeholders in the daily Security posture check

The Compliance API offers two views of an organization's Security posture attestations. The Security posture endpoint returns current results and keeps no history. The Activity Feed delivers attestation activities, which a security information and event management (SIEM) store keeps. A daily check compares the two views for each security control and sorts each comparison into a row of a decision table.

Sometimes one view lacks something that the other has. A placeholder is a record that stands in for the missing piece. It is kept apart from the stored activities.

Two rows require a wait before a placeholder is created:

- **Row 10:** the response has an attestation, but the store has no activity for the control, or every stored activity is older than `attested_at`.
- **Row 11:** `status` is `failed` and `current_value` is `null`, and the store lacks an attestation as Failed (`control_failed`).

Because the feed can deliver late, both rows begin with another read of the feed. The placeholder is stored and flagged only if nothing arrives within 15 days, which is how far the daily re-read of the feed reaches. The first run for an organization is the exception: the placeholder is stored immediately and gets no review.

The 15 days start at different moments. Row 10 counts from `attested_at`. Row 11 counts from the first run that shows the `status`.

Keys differ too. A row 10 placeholder is identified by the control together with `attested_at`, and its re-read begins at the newest stored activity for that control, or at `attested_at` inclusive when none is stored. Placeholders for row 11, like those for rows 9 (an accepted risk with a passing check and `null` attestation) and 15 (an attestation most likely cleared), are keyed on the control alone.